**Q: My assistant's project notes are spread over a dozen markdown files, and each new session starts by piecing them together. Is the Saga plugin meant for that kind of mess?**

Yes, that is the situation it targets. Saga — Project Tracker for AI Agents, a plugin in the Claude marketplace, gives an AI assistant a structured SQLite database to use in place of scattered markdown files. The database tracks six kinds of things: projects, epics, tasks, subtasks, notes and decisions. It tracks them across sessions, so what was recorded in one session is still there in the next. The listing states the goal in its own words as "No more scattered markdown files."